`upstream.tls` holds the two keys with which `mcp-proxy`, the Claude Enterprise MCP tunnel stack's proxy, verifies `https://` routes, and such a route needs one of them. `include_system_cas` defaults to `false`, and setting it to `true` makes the proxy trust public certificate authorities (CAs) and any CA added to the image. `ca_file` has no default and gives the path of a CA bundle, which the operator mounts in the proxy's container. The first option looks like this:

```yaml
upstream:
  tls:
    include_system_cas: true
```